**`modelUsage` and `model_usage`**

`modelUsage` (TypeScript) and `model_usage` (Python) are the Claude Agent SDK's fields for per-model cost. They appear on the result message, typed `SDKResultMessage` in TypeScript and `ResultMessage` in Python, alongside the cumulative total.

```typescript
// message is an SDKResultMessage
console.log(message.modelUsage);
```

```python
# message is a ResultMessage
print(message.model_usage)
```

Both SDKs share one cost model, so only the spelling of the field name differs.